Two test phones are plugged into a freelance contractor's laptop, and he also keeps a virtual phone around for quick checks. He is thinking of letting Claude help manage them and wants to know exactly which tools would be involved on the device side.

Replicant MCP, an Android MCP server in the Claude marketplace, manages emulators and devices via ADB. Five of its 14 tools are the ADB and emulator tools:

```
adb-device
adb-app
adb-logcat
adb-shell
emulator-device
```

Four of them share the `adb-` prefix: `adb-device`, `adb-app`, `adb-logcat` and `adb-shell`. The fifth, `emulator-device`, is named for emulators. They sit alongside the abilities that the plugin's listing describes, which include launching emulators, managing devices and analyzing logcat output. The contractor works with all of this through natural conversation with Claude.